**`check-gateway` printed a bunch of lines. What am I looking at, and how do I know it passed?**

The `cma-server check-gateway` command in self-hosted Claude Managed Agents sends your MCP gateway valid and invalid agent tokens, and it prints one line for every request it sends, showing what the gateway answered.

After those lines, a passing run prints a line beginning with `check-gateway: PASS` and exits with code `0`. A failing run explains the problem on a line beginning with `check-gateway:` and exits with code `1`. Both outcomes share the `check-gateway:` prefix, so look for `PASS` after it or check the exit code:

```bash
./cma-server check-gateway -config check-gateway.yaml -agent agent_011CYm1BLqPXpQRk5khsSXrs \
  -url https://mcp-gateway.example.com/tickets
echo $?
```